Amara has to audit two hundred service folders for an outdated logging call. Her plan so far is to ask Claude about each folder in turn and merge the answers in a spreadsheet.

A dynamic workflow in Claude Code fits a job of this shape. It is a script that orchestrates many subagents in the background and returns one consolidated result. A subagent is an agent with its own context window that handles a task. The built-in tool that runs a dynamic workflow is `Workflow`, whereas the `Agent` tool spawns a subagent for a task. Amara can describe the audit and ask Claude to run it as a dynamic workflow, then read a single combined result. In permission rules and hook matchers, the exact name is `Workflow`.